**Do I need to fix folder permissions before installing Claude Code on Windows?**

*A coworker on Linux had to change ownership of some folders before Claude Code would install, so I assume I should do the equivalent on my Windows laptop first.*

Probably not. On Windows, the Claude Code install writes under `%USERPROFILE%`, and your user account can write there by default. Directory permission trouble rarely comes up on that platform and is mostly a macOS and Linux concern.

You also don't need to guess in advance which folder might be a problem. When a Claude Code install fails because of permissions, the error names the path it couldn't create or write, so run the install and read the path out of the message if it fails.